Memory stores reach developers through the Managed Agents API, where they give Claude agents information that carries over between sessions. Their status is beta throughout, for every model and on each platform that offers them. Those platforms are the Claude API, Amazon Bedrock, Claude Platform on AWS, and Claude Models on Google Cloud (Anthropic managed).